**Very long argument names from a code generator**

*Our generator flattens nested fields, so we get arguments like `shipping.address.zip`, and one monster is 70 characters long. Tool names can go to 128, so I assume this is fine?*

The dotted name is fine, and the 70-character one is not. Property names inside a custom tool's `input_schema` have their own rule in Claude Managed Agents (beta): 1 to 64 characters, made of letters, digits, underscores, dots and hyphens. The 128-character limit belongs to the tool's `name`, which doesn't permit dots.

This schema satisfies the property rule:

```json
{
  "type": "object",
  "properties": {
    "shipping.address.zip": { "type": "string" },
    "gift-wrap_2": { "type": "boolean" }
  }
}
```

Shorten the long argument to 64 characters or fewer before you declare the tool.